**tres-tx-story: text inside nodes**

The tres-tx-story skill in the TRES Finance plugin for Claude Code limits how much text each node of its transaction diagram may hold. A wallet circle takes three lines at most: the name, the address in monospace and the role. Wallet names longer than 10 characters are truncated. The contract rectangle takes five lines at most: name, subname, function, monospace address and type. Those lines are centred at x=328 and must fit within 152px, roughly 21 characters at 9px, with anything longer truncated.